**How the Claude API knows which conversation a piece of reasoning belongs to**

To tell whether replayed reasoning still fits a request, the Claude API needs a record of the circumstances in which it was written. For preserved-thinking models such as Claude Fable 5.1, Opus 5.5 and Claude Haiku 5.5, which tie reasoning to its originating conversation, that record covers all messages preceding the reasoning, the set of `tools`, the top-level `system` prompt, and the producing model. A block from the fifth turn is therefore bound to everything sent ahead of it. The field that carries this record is the `signature` of each `thinking` block.